**Q: If I fire two mcpdo commands at the same moment, what stops the MCP Inspector from launching two background daemons? And can I find the running one's process ID somewhere?**

Both answers lead to `mcpdod.lock`, the single-instance lock of `mcpdod`, mcpdo's connection daemon in Inspector v2. The file lives in the daemon directory (default `~/.mcp-inspector`), has mode `0600`, and contains the daemon's pid.

When two starts race, this `O_EXCL` lock lets exactly one of them win. A clean stop removes the lock. After a crash the file stays behind, and the next mcpdo command starts a fresh daemon that reclaims it. A live daemon is never taken over.

To locate a stray daemon by name, run:

```
pgrep mcpdod
```

This works because the daemon sets its process title to `mcpdod`.